**How to prepare a hosted Claude Agent SDK agent for production**

These steps apply to the Python research agent in the Claude Cookbook notebook "Hosting your agent", whose HTTP server is `server.py`. They cover the Docker, Modal and Kubernetes deployments.

**1. Export traces.** The Claude Agent SDK emits OpenTelemetry spans for every turn and every tool call. Two environment variables send them to your collector:

```
OTEL_EXPORTER_OTLP_ENDPOINT=http://your-collector:4317
OTEL_SERVICE_NAME=research-agent
```

Set them in `docker-compose.yml`, in `modal_app.py`, or in your Kubernetes Deployment, depending on the host. `server.py` needs no edits.

**2. Wire up liveness.** A liveness probe is the check an orchestrator makes to see whether the container is still working. `server.py` already has `GET /health`, so aim the probe there: `healthcheck:` in Compose, health checks on Modal, or `livenessProbe` in Kubernetes.

**3. Decide where transcripts live.** On a single host or on Modal, mounting a volume at `/data` is fine. For multi-host production, add a `SessionStore` adapter, which mirrors session transcripts to shared storage such as S3, Postgres or Redis.

**4. Define what clients receive.** `server.py` streams raw SDK message types to its callers. That suits a cookbook example. For a real API, design a stable wire format of your own so that upgrading the SDK version does not break clients.

A full production checklist also includes auth, graceful shutdown, idle-timeout tuning, autoscaling and cost controls.